Ingrid manages an AWS account with dozens of KMS keys and IAM roles. She needs to find out which key and which role her company's Claude encryption setup refers to, and nobody wrote it down.

The Claude API's Get External Key endpoint, `GET /v1/organizations/external_keys/{external_key_id}`, shows it. This beta organization endpoint returns one external key config, a CMEK key record, and the provider details sit in `provider_config`. For an AWS key, the example response contains:

```json
"provider_config": {
  "kms_arn": "arn:aws:kms:us-east-1:111122223333:key/abcd1234-5678-90ab-cdef-000011112222",
  "type": "aws",
  "region": "us-east-1",
  "role_arn": "arn:aws:iam::111122223333:role/anthropic-cmek"
}
```

Here `type` is `"aws"`, `kms_arn` is the ARN (the AWS resource identifier) of the KMS key, `region` names the AWS region, and `role_arn` is the ARN of an IAM role. Ingrid matches both ARNs against her account. Once any workspace references the config, these provider fields are effectively immutable.